**Keeping one-hour Microsoft 365 tokens in Claude Desktop**

To keep standard one-hour tokens for the bundled Microsoft 365 connector in Claude Desktop, an administrator has to choose `disabled` explicitly, because the default is `enabled`. The switch does not act right away: it applies only to tokens that are issued once the connector has started again. It lives in the managed configuration key `managedMcpServers`, on the built-in entry with `"server": "microsoft365"`, and is named `continuousAccessEvaluation`. Support for it came with v1.49585.0 on 2026-09-08.